**Some Claude API requests from my sandbox succeed and others get rejected. What gives?**

*I run Claude Managed Agents with `limited` networking and added `api.anthropic.com` to `allowed_hosts`. I assumed that settled it.*

It settles only the network side. In a Managed Agents (beta) cloud sandbox with `limited` networking, `allowed_hosts` lists the hosts that sandbox code may contact, so allowing `api.anthropic.com` lets that code call the Claude API. The API then rejects some of those calls. Two things determine which ones: what the call does, and which organization owns the key it uses.

Watch the calendar too. Before December 14, 2026, the API rejects fewer of these calls, so success before that date doesn't prove a call will keep working. Separately, never give the agent a Claude API key or access token, even in a vault.